Arrival order of Claude Managed Agents webhook events carries no guarantee of matching the order in which things occurred. `session.status_idled` may show up ahead of `session.outcome_evaluation_ended`, and a `.deleted` event can precede the `.archived` event for the same resource. Handlers should take state from the fetched resource. With the Python `anthropic` SDK, where `event` is the result of `client.beta.webhooks.unwrap()`:

```python
data = event.data
match data.type:
    case "session.status_idled":
        session = client.beta.sessions.retrieve(data.session_id)
```

For `.deleted` events nothing remains to fetch, so the event itself is final.